Before adding a per-agent activity panel to a translation agency's workflow app, the developer hunts for a switch that turns on separate histories for each agent. He also wonders whether he must move to a particular model first.

No such switch is needed. Session threads, where each agent of a multiagent session does its own work, are always on in Claude Managed Agents. They are in beta on every model, so the status is the same for `claude-opus-5-5`, `claude-sonnet-4-6` and `claude-haiku-4-5-20251001`, among other supported models.

What the requests do require is the beta header `managed-agents-2026-04-01`. Beta headers give access to experimental features before they become part of the standard API. With that header in place, the panel can read one agent's events from its thread stream:

```
/v1/sessions/{session_id}/threads/{thread_id}/stream
```